**Our company has a BAA with Anthropic plus Legacy ZDR. The Verification Portal is asking whether our org is free of PHI so we can get EFS. Should I just confirm?**

Don't confirm it for your current organization. A company that holds both a Business Associate Agreement (BAA) with Anthropic and Legacy Zero Data Retention (ZDR) should use Enterprise Frontier Safeguards (EFS, in beta) in a new organization. That guidance applies when you set up EFS on Claude Platform on AWS.

The warning covers both routes for the confirmation. Avoid stating in the Verification Portal that the current organization is free of protected health information (PHI), and don't make that statement through your Anthropic account team either.